**Is `monthly_limit` in dollars, and what about a weekly budget?**

*For a $500 cap I was going to put `"monthly_limit": 500` in the `extra_usage` object our LLM gateway returns to Claude Desktop from `/api/oauth/usage`. Also, our budget is weekly, so I figured that field doesn't apply to us.*

Both assumptions need correcting. `monthly_limit` and `used_credits` hold the amounts multiplied by 100, so $500.00 is `50000`; sending `500` would mean $5.00. And despite its name, `monthly_limit` carries the limit for whatever period the spend limit has. The period goes in the `group` field of the `spend` entry in `limits`, which for you is `weekly`.

```json
"extra_usage": {
  "is_enabled": true,
  "monthly_limit": 50000,
  "used_credits": 27140,
  "utilization": 54,
  "currency": "USD"
}
```

That example means $271.40 used out of $500.00.